The filtering and sorting options of Claude Managed Agents, Anthropic's fully managed harness for autonomous Claude agents, were extended on May 6, 2026. For sessions, the update provided a filter on status. For events, it provided two filters: one on event type and one on creation time. Managed Agents launched in beta on April 8, 2026, with the `managed-agents-2026-04-01` header required on all endpoints.